**Deciding when Claude loads connector tools**

Someone who uses connectors, which link Claude to outside apps and give it tools to act there, can choose whether those tools load on demand or up front. On-demand loading is labeled **Only when a chat needs them**, and up-front loading is labeled **At the start of every chat**. Keeping the default is also fine. To make the choice on claude.ai or in the Claude desktop app, open **Settings > Capabilities** at claude.ai/settings/capabilities and use the menu called **Connectors in new chats**.